For the first 20 minutes of a student's research, a law clinic's own files will beat any Westlaw query, because they are already vetted and specific to the jurisdiction. That is the claim made in Anthropic's legal-clinic plugin about seed documents, the materials uploaded by the supervising attorney at cold-start (prior memos, example case files, intake forms, local court rules, filing guides and the handbook). Claude is therefore instructed to read them ahead of building any roadmap, an instruction that forms Step 0 of the `research-start` skill.